**Q: I'm building the token endpoint for our Claude Tag authorization server connection. What exactly arrives on the wire?**

In this connection type, Claude trades a short-lived identity token for an access token from your own OAuth 2.0 server. It does so with a standard JWT bearer grant (RFC 7523): an HTTPS `POST` to your token endpoint with `Content-Type: application/x-www-form-urlencoded` and `Accept: application/json`. The form body looks like this:

```text
grant_type=urn:ietf:params:oauth:grant-type:jwt-bearer&assertion=<identity token>[&resource=<resource>][&scope=<scopes>]
```

The `assertion` field holds the identity token. The bracketed fields are optional: `resource` (RFC 8707) and `scope` appear only if they were set when the server was connected in the console, so your handler should cope with their absence.